**Validating and tagging a plugin release from inside Claude Code**

Plugin authors can check a path and create a release tag without leaving an interactive Claude Code terminal session. The check's result is printed inline. Tagging matches the shell command `claude plugin tag`, with an optional path and the flags `--push`, `--dry-run` and `--force` (or `-f`). If you get usage text back, you passed a different flag or one argument too many. The two commands are `/plugin validate` and `/plugin tag`:

```text
/plugin validate <path>
/plugin tag --dry-run
```